IP allowlists in Claude Enterprise treat two MCP tunnel credentials differently. A connect token is covered by the organization's allowlist, so any install that uses one needs an entry on it. A research preview tunnel's token is not covered, and the allowlist puts no limit on where it works. Review the allowlist before migrating a tunnel from the research preview, and add an entry for an install that will use a connect token.